Nobody on the team remembers writing code that edits chat history, yet their film-festival scheduling bot on `claude-fable-5-1` keeps getting the Claude API error that a thinking block is "bound to a different conversation". They want to make the bot append-only, so that earlier content stays fixed and updates go at the end.

The first job is identifying the change. The block failed the prefix check, so something before it differs from what Claude saw, and the 400 error can name what that is.

To locate the responsible code, use Claude Code. Update it first:

```text
claude update
```

Then, in Claude Code inside the bot's repository, run:

```text
/claude-api preserved-thinking-migration
```

Searching by hand is also an option. After the change is found, the code has to stop making it, or new conversations can fail the same way.